Viktor, an IT manager, has been told to bring Claude Code cloud tasks in-house. His capacity plan reserves servers for three things: the workers, a job queue and a web front end for developers.

Only the first is his to run. A Claude Code self-hosted environment (public beta on Team and Enterprise plans, off by default) moves session execution into the company's network. The control plane remains Anthropic-hosted: session orchestration, queueing and the claude.ai interface continue to run on Anthropic's infrastructure.

In practice, the organization creates an environment on the **Cloud environments** page in claude.ai admin settings, and Viktor deploys runners, the programs that execute sessions on his hosts. When a developer picks that environment, Anthropic's control plane places the session on its queue, and a runner claims it. Viktor builds and maintains the runner image, operates the fleet and controls its network.